**Adding Claude when Slack limits who can add people**

Some Slack channels and workspaces let only certain members add people, and that limit can block an attempt to invite Claude for Claude Tag. Two routes remain. A colleague who has the right to add people to the channel can add Claude. Or you can go to **Channel details**, open **Agents & apps** (named **Integrations** in some versions of Slack), choose **Add** and select **Claude**. You'll recognize the situation by Slack's error: "You don't have permission to invite people to this channel".